Half of a harbor-scheduling agent's plumbing already exists: in-house Go code claims each job. The remaining piece is executing the agent's tool calls on the port's server, and the developer doesn't want a second component competing for jobs.

The Python, TypeScript, and Go SDKs offer three helpers for self-hosted sandboxes in Claude Managed Agents (beta, Claude API and Claude Platform on AWS). For already-claimed work, the session tool runner fits: `client.Beta.Sessions.Events.NewToolRunner()` in Go, `client.beta.sessions.events.tool_runner()` in Python, `client.beta.sessions.events.toolRunner()` in TypeScript. Given a session ID and a tool list, it runs tool calls for that single session.

The other two cover different needs. `EnvironmentWorker` handles polling, setup, and tool runs end to end and suits most cases. The poller (Go `environments.NewWorkPoller()`, Python `work.poller()`, TypeScript `new WorkPoller()`) hands you each claimed session, for instance to launch a sandbox.